To keep the admin console tidy, an engineer at a wedding planning app proposes one shared space in Keycloak for everything: the venue tools, the guest list tools, and both the staging and production agents. The agents run on self-hosted Claude Managed Agents deployments, which sign workload authorization grants that Keycloak accepts.

The tidy layout is unsafe. Keycloak doesn't check `resource` in those grants, so the realm has to provide the separation itself. In a shared realm, one MCP server can get a token that another accepts.

Each realm serves only one deployment's agents and one MCP server with one tenant. Another MCP server needs its own realm, and so does another deployment. For this app, the venue server and the guest list server get separate realms, and the realm setup is repeated for the staging deployment and the production deployment.